A brewery chain's engineer has a signed certificate and key in hand for the link between claude.ai and a private ordering system, and is tempted to install the chart right away and see whether it connects.

An MCP tunnel in Claude Enterprise with the "Your own server certificate" option calls for preparation before deployment. With an Owner, add the issuing certificate authority (CA) to the tunnel. Check the server certificate next, and go on only if it passes. Then swap the `certificates` block in `values.yaml` for this:

```yaml
certificates:
  serverCertSecret: tunnel-tls
```

Give the proxy its certificate by creating that Secret from the directory that holds both files:

```bash
kubectl -n mcp-tunnel create secret generic tunnel-tls \
  --from-file=tls.crt --from-file=tls.key
```

The command assumes an install named `mcp-tunnel`, which is also the namespace.